**`zoom` on by default and settings per member: which computer use version?**

If a computer use integration on the Claude API has `zoom` active without asking for it, configures individual members through `configs`, takes several actions in a single turn (batch actions), and sends no beta header, it matches the toolset released out of beta on August 19, 2026: `computer_toolset_20260801`. Teams on earlier beta versions could keep using them. Those moving from `computer_20251124` had to rework how they shaped requests and handled the tool.